A `CreateStreaming` result in the Claude API C# SDK is not a cached response. The object that `client.Messages.CreateStreaming(parameters)` returns sends a new request to the API on every pass over it, so it should be consumed exactly once. Keeping it in a variable does not change that:

```csharp
var aggregator = new MessageContentAggregator();
await foreach (RawMessageStreamEvent streamEvent in client.Messages.CreateStreaming(parameters).CollectAsync(aggregator))
{
    // the only pass over this stream
}
Message message = aggregator.Message();
```

Code that needs the result later should keep the final `Message` instead of reading the stream a second time.